Claude Desktop's Code tab, when running on Anthropic's API, began ignoring two kinds of values in Claude Code 2.1.332 if they sit in the user's own settings beside a gateway address. The first kind is default, side-request, alias and subagent model ids that don't start with `claude`. The second is a `CLAUDE_CODE_AUTO_COMPACT_WINDOW` under 200K, for which the changelog says to use `/autocompact` instead.